Clear Street is a plugin listed in the Claude marketplace, at claude.com/marketplace/plugins/clearstreet. Its listing sums up its purpose in one line: "Research and Analyze Stocks and Options." The plugin is offered under the name Clear Street MCP and comes with an "Add to Claude" option on its marketplace page.